Anthropic's apt repository for the Claude desktop app on Linux (beta) is registered with one command, run after the signing key has been downloaded and verified. It writes an entry for the `amd64` and `arm64` architectures to `/etc/apt/sources.list.d/claude-desktop.list` and points `signed-by` at the key file:

```bash
echo "deb [arch=amd64,arm64 signed-by=/usr/share/keyrings/claude-desktop-archive-keyring.asc] https://downloads.claude.ai/claude-desktop/apt/stable stable main" | sudo tee /etc/apt/sources.list.d/claude-desktop.list
```